**A conversation about missing encryption settings in the Claude Console**

Tomas is setting up customer-managed encryption keys (CMEK), the feature that lets a Claude workspace use a key from the organization's own key management service. He asks his colleague Adaeze for help.

**Tomas:** I'm on the Data retention page, and I can't see an **Encryption keys** section anywhere.

**Adaeze:** Look at the dropdown menu at the top of that page. Pick **Organization** from it.

**Tomas:** There it is. What would it have meant if it still hadn't shown up?

**Adaeze:** One of two things. Your role might not include that section, or CMEK might not be turned on for our organization.

**Tomas:** And if it were the second, who fixes that?

**Adaeze:** Our Anthropic account team. They're the ones who turn CMEK on for an organization.

**Tomas:** Next problem. I opened the workspace that should get the key, and it has no **Encryption key** setting.

**Adaeze:** Does that workspace retain data?

**Tomas:** No, it doesn't.

**Adaeze:** That explains it. The setting is offered only on workspaces that retain data. Select **Standard data retention** for the workspace first, then come back for the key.

**Tomas:** So these were separate issues with nearly the same name.

**Adaeze:** Right. When the **Encryption keys** section is absent, check the dropdown selection, then your role, then whether CMEK is on. When a workspace lacks its **Encryption key** setting, check that workspace's retention choice.